A logistics analytics company has served customers through the Claude API for a year and is now moving some traffic to Claude Platform on AWS. The customer IDs it copied over look right, yet requests on the new route are refused. Both accounts belong to the company, so the developer expected them to be interchangeable.

The IDs belong to user profiles, the records that attribute requests to end customers, and these were created in the Claude API organization. Outside Microsoft Foundry, the ID check can fail when the request comes from one organization and the user profile from another. Common ownership of the two organizations makes no difference, and the result is a `400` error of type `invalid_request_error`. The company's Anthropic account team can arrange for one organization to share its user profiles with the other, so the developer should ask for that.